**Q: Can an agent built on the TypeScript Agent SDK open PDFs and images, or is file reading plain text only?**

It handles more than text. The `Read` tool reads files from the local filesystem, including text files, images, PDFs and Jupyter notebooks. Its input type is `FileReadInput`, in which only `file_path` is required. The optional fields are the numbers `offset` and `limit`, the string `pages`, and the boolean `allow_large` (Agent SDK v0.3.296 or later).

For a PDF, `pages` selects a page range, written as a string such as `"1-5"`:

```json
{
  "file_path": "/project/docs/manual.pdf",
  "pages": "1-5"
}
```